**Reprocessing an archive of documents with Claude**

A team needs Claude to summarize a backlog of old support tickets, and the results will be read whenever they are ready. No person is watching a screen for any single reply, so response time is not a constraint and spend can be cut without touching quality. The Claude API lever for this shape of work is the Batch API. If the same summarizer ran inside an interface where an agent clicks a ticket and waits for the text, batching should be skipped.